Nadia oversees productivity software at a consulting firm where staff use Office Agent. She wants to see how one connector is used there on a given day, first across the Office products and then inside just one of them.

Two objects in the Claude platform's organization Analytics API match those two views. `AnalyticsConnectorOfficeMetrics` gives Office Agent activity metrics for a single connector on a given day, broken out by Office product. `AnalyticsConnectorOfficeProductMetrics` gives Office Agent activity metrics for a single connector on a given day within one Office product. The names differ only by the word `Product`, which marks the narrower object. Nadia turns to `AnalyticsConnectorOfficeMetrics` for the product-by-product breakdown and to `AnalyticsConnectorOfficeProductMetrics` when her question concerns the connector's activity in a single Office product.